**Projects in a Claude Desktop export zip file**

A Claude Desktop export zip file for Claude for Government includes your projects and their instructions. A project's files are included only if its folder is directly inside Claude Desktop's `Projects` folder, which by default is `Claude/Projects` in your home folder. On the new computer, accept the imported instructions. To use the project's files in Chat, add the folder again and start a new chat.